A wedding photographer's gallery tool has an agent tagging faces, resizing prints and building a slideshow in three separate scripts. The couple decides against the slideshow, and the developer wants to drop that job and leave the other two running.

In a Claude Managed Agents session with async tools (beta, header `managed-agents-2026-04-01`), the agent can list the open scripts of its primary thread and end one of them. Once it does, the server closes the open calls that belong to that script. The client asks for this in a `user.message`, such as "End the slideshow script and continue the rest." The request carries no guarantee, because the agent might not act on it. If the script must end, a `user.interrupt` event does it, and it ends every open script on the threads that it reaches.